What should C# code do once it has to drop its trailing assistant message? On Opus 4.6+, Sonnet 4.6+, Claude Haiku 5.5, Mythos 5/5.1/5.2 and Fable 5/5.1/5.2, a Messages request that ends with an `AssistantMessageParam` (a prefill) fails with status 400. The migration has two steps: remove that last assistant message, then use structured outputs in its place. The Anthropic C# SDK configures structured outputs through `OutputConfig.Format`.